The developer of a single-tenant tutoring platform hard-coded a guess for how long each school's Claude token lasts, and the scheduler cannot tell when renewal is really due.

No guess is needed. With Linked billing (Claude Platform OAuth, in beta), where each customer has an OAuth access token that bills only them, a successful `200` refresh returns four fields: `access_token`, `refresh_token`, `expires_in` and `refresh_token_expires_in`. Anthropic's Python refresh sample notes the time before it sends the request and adds each lifetime to that moment, giving absolute expiry times in Unix seconds:

```python
issued_at = int(time.time())
response = httpx2.post(TOKEN_URL, json=request, timeout=REQUEST_TIMEOUT)
# after confirming a 200 status:
body = response.json()
expires_at = issued_at + body["expires_in"]
refresh_expires_at = issued_at + body["refresh_token_expires_in"]
```

Here `TOKEN_URL` is `https://auth.claude.com/v1/oauth/token`. Store both new tokens with both times, because a refresh replaces the refresh token that was sent.